The 4.x Sonnet models, Claude Sonnet 4.6 (`claude-sonnet-4-6`) and Claude Sonnet 4.5, have thinking off by default and think only when a request sets the `thinking` parameter. Claude Sonnet 4.6 accepts two mechanisms: adaptive thinking (`type: adaptive`, where the model determines when and how much to think) and legacy manual extended thinking (`type: enabled` with `budget_tokens`). Claude Sonnet 4.5 accepts the manual mechanism only, and the model is retired everywhere except Amazon Bedrock (`bedrock-runtime`).